A connector's test page is a claude.ai page for trying sign-up from your connector, part of the Signing in with Claude beta. Every click of **Connect** or **Test again** there displays the **Continue with Claude** dialog box. Nothing you do on the page starts an Anthropic review. Use it before requesting one, because once Anthropic turns the dialog box on for your listing, you can't limit it to testers.